**Finished work seems to have vanished**

Before switching laptops, a data scientist named Ingrid tidied up by archiving her completed work in Claude Desktop connected to Claude for Government. She imported her exported zip file on the new laptop, and those items aren't in the sidebar.

Cowork tasks and Code sessions that were archived on the old computer arrive archived, which keeps them out of the sidebar. Each kind has its own way to show them.

For Cowork tasks, Ingrid goes to where her Cowork tasks are listed, hovers over **Recents** in the sidebar, and clicks the filter icon, **Filter and group recents**. Then she selects **Status > Archived**.

For Code sessions, she opens the **Code** tab, hovers over the heading above the session list, and clicks the **Group and sort** icon. She clicks **View all**, then **Archived**.